A developer writing a podcast show-notes generator in Python has been pasting temporary login strings into a config file so that her script can reach Claude through Google Cloud. She would like the client library to find her login on its own.

The Anthropic SDK already works this way with Claude Models on Google Cloud (Google managed). Its client, `AnthropicVertex` in Python, authenticates with Google Cloud's Application Default Credentials. If these are not yet set up, she might need to run one gcloud CLI command:

```bash
gcloud auth application-default login
```

The client is then created with only a project and a region:

```python
from anthropic import AnthropicVertex

client = AnthropicVertex(project_id="MY_PROJECT_ID", region="global")
```

The identity behind those credentials still needs an IAM role that includes `aiplatform.endpoints.predict`.